# How to form `RemoteTrigger` inputs for events and run logs

Claude Code's `RemoteTrigger` tool manages cloud scheduled tasks, the scheduled and triggered Claude Code runs hosted in the cloud. In the TypeScript Agent SDK its input type is `RemoteTriggerInput`, and the `action` field decides which other fields have to be present.

| `action` | `trigger_id` required | `body` |
|---|---|---|
| `"list"` | | |
| `"get"` | yes | |
| `"create"` | | required |
| `"update"` | yes | required |
| `"run"` | yes | optional |
| `"create_webhook_trigger"` | | required |
| `"list_runs"` | yes | |
| `"get_run_log"` | | |

**Have an event start a task.** Use `create_webhook_trigger`, available from Claude Code v2.1.225. The task must already exist, because this action attaches an event source to it, for example a GitHub event that then fires the task. Put three things in `body`: the source, the events, and the task to fire.

**Find a recent run.** Call `list_runs` with the task's `trigger_id`. It lists that task's recent runs.

**Read what a run did.** Take the run's ID from the `list_runs` result and pass it as `session_id` to `get_run_log`, which reads the log of that one run.

```typescript
declare const triggerId: string; // the scheduled task
declare const sessionId: string; // taken from a list_runs result

const listRuns = { action: "list_runs", trigger_id: triggerId };
const readLog = { action: "get_run_log", session_id: sessionId };
```

**Page through long results.** Add a `cursor` string to either of those inputs. It works for the list of runs and for a run's log alike.

Both `list_runs` and `get_run_log` need Claude Code v2.1.227 or later.